A theater-ticketing service has closed a touring show, and its developer wants the show's Slack channel out of Claude Tag for good. He has found the switch that guards against deletion but has typed it next to `enabled`, inside `settings`.

It belongs one level up. In Anthropic's Terraform provider for the Claude Tag API (beta, Claude Enterprise organizations only), `deletion_protection` sits on the resource itself:

```hcl
resource "anthropic_beta_claude_tag_slack_channel" "tour" {
  slack = {
    workspace_id = "T01ABCD2EFG"
    channel_id   = "C0123456789"
  }

  deletion_protection = false

  settings = {
    enabled = false
  }
}
```

He runs `terraform apply` with this block first. `enabled = false` is there because the API usually refuses removal while Claude is on; under a restricted compliance configuration, `enabled` stays unchanged. Afterward he checks the channel in claude.ai, exports needed transcripts, deletes the block, and applies again. That second apply removes the channel irreversibly.